Speed, effort and inference geography for a Claude Managed Agents agent are set where the model is chosen. A plain model ID string such as `"claude-opus-5-6"` leaves no room for them, so the field also has an object form whose keys are `id`, `speed`, `effort` and `inference_geo`. That field is `model`, and `agents.create()` requires it in one form or the other. The only other mandatory field is `name`, which must be between 1 and 256 characters long.